A product director preparing a budget request needs an example of a company that measured how much faster it ships after adopting an AI coding assistant. Anthropic's Claude Enterprise case study on League, a North American healthcare company, reports one. According to that case study, League cut its product development cycle times in half across its product organization. The measure runs from idea through pull request, so it covers the span between conceiving a change and submitting the code for review. The period is the four months after the Accelatron, a 48-hour company event League held in March in which teams tried to take real backlog items to production. When citing the figure, the director should keep both limits: idea through pull request, over those four months.